For practicing the Agent Battle workshop at home, the right configuration is a local event server with one quick-tunnel, which the workshop calls SOLO mode. Setup chooses it whenever `EVENT_URL` is empty in the event settings file. Participants do not need to export `EVENT_URL`, `LEADERBOARD_KEY` or `MC_SEED` themselves, and Claude, running the `/cwc-setup` command from anthropics/cwc-workshops, is told not to hold up setup over them, because `setup.sh` loads all three on its own from `.env.event`.